In Anthropic's `k12-lesson-plan-creation` skill, the Discussion phase of a typical grades 3–5 English language arts lesson runs on Think-Write-Pair-Share, so that all students write before speaking. Its questions progress in a set order: general understanding → key details → vocabulary/structure → author's craft. The Vocabulary phase comes next and teaches 2 Tier 2 words with their context in the text. Students then use those words in the writing task.